The `user.define_outcome` event is the default opener for a single-deliverable session in Claude Managed Agents (beta). It states the task along with a rubric, and the agent's work is then graded and revised against that rubric. Use it in place of `user.message` when the session's job is one artifact, one report, one PR or one dataset.

```python
{
    "type": "user.define_outcome",
    "description": "Build a DCF model for Costco in .xlsx",
    "rubric": {"type": "text", "content": RUBRIC_MD},
}
```